**Q: I review our analysts' docs. What should a write-up of a warehouse table contain under the data-context-extractor standards?**

Seven items are listed for table documentation in the Reference File Standards of data-context-extractor, a skill in the data plugin of Anthropic's anthropics/knowledge-work-plugins repository that generates company-specific data analysis skills. Each table's documentation should include:

- **Location**: the full table path
- **Description**: what the table contains and when to use it
- **Primary Key**: how to uniquely identify rows
- **Update Frequency**: how often the data refreshes
- **Key Columns**: a table describing the main columns
- **Relationships**: how the table joins to others
- **Sample Queries**: common query patterns for the table

Metrics and entities have their own separate field lists in the same standards.